**Our `claude -p` job runs on a third-party provider and we never pass a permission mode. After updating, it isn't in auto mode. Bug?**

No, that change was deliberate. Claude Code 2.1.302 (October 16, 2026) changed `claude -p` and Agent SDK sessions that have no permission mode set so that they start in `default` mode in three situations: on third-party providers, with telemetry turned off, or on a fresh install. Your job falls under the first.

To keep auto mode, ask for it explicitly by adding this flag to the `claude -p` command:

```
--permission-mode auto
```

The change concerned only sessions with no permission mode specified.